Marcus, an operations lead, is drawing a flowchart of how a customer request becomes a price at his plant. He assumes the customer's inquiry gets captured, then passed into the data-joining step, then handed on to pricing in one straight line.

That line is wrong for the Claude for Manufacturing plugin. The quote-build skill's stated chain position is the final step of Chain 1, RFQ to quote. It depends on two skills, `customer-inquiry-intake` and `data-consolidate`, as two independent inputs, not as a pipe from one through the other. On Marcus's chart, two arrows should point into quote-build: one from `customer-inquiry-intake` and one from `data-consolidate`. No arrow runs from the intake through the consolidation step.